**Q: Where do I actually see the discount after retrying a refused Claude request with a credit token?**

Look at the token counts in the retry's `usage` object. Fallback credit, the Claude Platform beta enabled by `fallback-credit-2026-07-01`, works by moving tokens between two fields. `cache_creation_input_tokens` comes back lower, and `cache_read_input_tokens` comes back higher by the same amount. If the credit covered 100,000 tokens, for example, the creation count drops by 100,000 and the read count rises by 100,000. The saving follows from that shift, because the moved tokens are billed at the cache read price of the model you retried on instead of its write price.